Three software vendors are on the shortlist at an elevator-maintenance contractor, and each advertises an OAuth-protected MCP server. The contractor wants its dispatch agent to call whichever one wins under the agent's own identity, with no stored secret.

Workload authorization grants (WAG), a by-request beta in Claude Managed Agents, provide that, but only with an MCP server that supports WAG. OAuth protection alone doesn't settle the question, so the developer checks each vendor's server documentation to confirm support before choosing. If the contractor ran the MCP server itself, it would set the server up to accept workload authorization grants.

A second prerequisite sits on the agent's side. The dispatch agent must declare the chosen server among its MCP servers, and the `wag` credential later uses the same `https` URL that was declared on the agent.